Late in the day, the developer of a Claude-powered crop-advice service for farmers finishes a test of a new prompt. Earlier test folders each contain a small JSON summary, this one does not, and she wonders whether the report will break without it.

It will not. In the per-variant contract of the claude-api skill's eval report builder, `summary.json` is optional. The file can carry `description`, `label`, `target` and `suspicious`, but when it is missing the builder falls back to the first line of the variant's `change.md`, the note on what changed and why.

Her `v2/change.md` therefore needs a clear opening line, for example:

```markdown
Ask for soil type before recommending fertilizer
```

Skipping `change.md` has a real cost for a non-baseline variant: the Harness Changes panel loses its rationale, and readers see a metric move without its cause.